**A system prompt doesn't make an offering non-promptable**

A non-promptable offering on Claude Platform is one that reliably limits the instructions to Claude, the output from Claude, or both. A system prompt alone isn't enough to earn that classification. The product needs guardrails that enforce the limit, because a limit on instructions or output counts only when the product enforces it.